Prompt injection affects the computer use tool when commands found in content compete with the developer's instructions. In some circumstances a Claude model running the tool, such as `claude-opus-5-6`, follows instructions on a webpage or inside an image, which can override what you asked for or cause mistakes. Anthropic has trained the model to resist these injections. Developers should nonetheless isolate Claude from sensitive data and actions.